**ContentBlockDelta**

ContentBlockDelta is the event type in a Claude response stream that carries chunks of the actual generated text. It appears repeatedly after a ContentBlockStart event and before the ContentBlockStop event that closes the block. Since these events contain the words Claude is writing, their content is what a chat application displays to users as the reply builds up on screen during a streamed API request.